A team that wants its AI assistant linked directly to its hiring and HR work in Workable can find a plugin for that purpose on the Claude marketplace. The link is made by an MCP server, the component that gives the assistant a set of tools for acting in Workable. The plugin is listed under the name Workable, its server is called the Workable MCP server, and the listing describes it as "Your AI assistant for Hiring and HR — inside Workable".